A paralegal hears that Claude has stopped learning from the way she corrects its email drafts. She expects a clean slate, yet Settings still shows a line describing how she likes her sign-offs.

That is expected in Claude for Outlook. Learning draft preferences from a user's edits to drafts is off unless Anthropic turns it on, and turning it off removes nothing. Edits to drafts and draft preferences already saved on the device stay there, and a summary already added to the Instructions field stays too.

She can delete that summary herself in Settings. To remove the saved edits and draft preferences from the device as well, she can select "Delete what Claude has learned about my writing" under "Writing style". That action also deletes her writing style guide and scratchpad, empties the Writing style field, and starts a new chat.